**Claude for Legal's ready-to-use artifacts**

Claude for Legal includes artifacts for legal work that come ready to use. Teams can adapt these artifacts with their own data and their own connectors, and they can share them across the business. The addition appears on the Claude Resources page under the Law heading, in an item titled "Introducing artifacts for legal work."